**When to set `CMA_SANDBOX_CPUS`**

`CMA_SANDBOX_CPUS` goes into `.env`, the settings file beside `docker-compose.yml`, when the self-hosted Claude Managed Agents Compose stack runs on a host with fewer than two CPUs. Its value is the host's CPU count, and it is added at the time you create the file. The normal requirement is an x86-64 or Arm host with at least two CPUs. On a single-CPU host, the line reads:

```bash
CMA_SANDBOX_CPUS=1
```